**Blocking unsandboxed SSH sessions**

If the sandbox fails to start on an SSH host, Claude Desktop on 3P lets the session go ahead unsandboxed with a warning, which is the `warn` behavior and the default. An administrator can choose `refuse` instead, which blocks new SSH sessions on such hosts and blocks every one on Windows hosts. This is a limited control: approved terminal commands, `!` commands, MCP servers, hooks, repository settings and the host's account fall outside its protection. The choice is made with the enum key `sshHostSandboxUnavailable`, supported since version 6.28899.2.